The Grafana Cloud plugin, listed in the Claude marketplace, connects Claude directly to a user's Grafana Cloud stack. Once connected, Claude can query four kinds of data in that stack: metrics, logs, traces, and profiles. The listing also says that the plugin lets Claude investigate incidents and act on dashboards and alerts. Its short description reads "Query metrics, logs, and traces and manage dashboards and alerts."